**A page that can be read but not acted on**

Grace handles engineering for one division of a chain of language schools. She can see the list of connected cloud accounts but finds no way to add one. In another organization she belongs to, the option is available, and she considers adding the account from there.

She shouldn't. The Verification Portal, where cloud accounts are linked to Anthropic, says "You have view-only access here", and for her the page has no **Link account** button. Switching to another organization to get the button is the wrong fix, because she can't move the link afterward.

Two routes are open to her. She can ask someone who is an admin of all the organizations linked to hers in the portal to link the account, or she can contact Anthropic support.